**What happens if `user_profile_id` gets added to an Access Transparency event whose leaf in the log never had it? Does it slip through?**

It fails verification, provided your verifier rebuilds a leaf version that includes the field. For `user_profile_id`, that is version `0x02` of the beta transparency log. An event served with that field as a string is rebuilt only under `0x02`, with the key in the JSON, so its hash can't match a stored leaf that lacks the key. The same guarantee covers the other two edits. Removing an optional field or changing its value in the served event also makes it fail, whichever leaf the log holds. The condition matters: the guarantee applies to verifiers that rebuild a version containing that field.